**Where did the second repository menu go in my scheduled task's GitHub trigger?**

*I edit scheduled tasks in Claude Code on the web fairly often. There used to be another repo dropdown underneath the first one sometimes, and I can't find it now.*

It was replaced. Claude Code 2.1.336 (December 3, 2026) improved the editing of a scheduled task's GitHub trigger in Claude Code on the web. Earlier, a second menu could appear below the trigger's repository menu. The release did away with that second menu and reordered the trigger's repository menu so that the task's own repositories are listed first.

When you edit the trigger, open its repository menu and look at the top of the list for the repositories that belong to the task.